An engineering manager sees his team spending its weeks maintaining homegrown plumbing that keeps AI agents running, with little time left for new products. He wonders whether a large company has handed that burden off, and which staff it started with.

Bristol Myers Squibb (BMS) started with its technical staff. According to Anthropic's case study "Speeding up new medicine discovery," BMS first rolled out Claude Code to its global developers and data scientists, a group the case study put at more than 3,000. The stated benefit was that they no longer had to build and maintain their own orchestration and agent infrastructure. With that work removed, they could focus on building new products instead. This rollout was the first step, and BMS expanded it as Claude Code was adopted.